Noah kept Claude away from a noisy folder of generated test fixtures by denying reads there. Later he asks Claude Code to add a new fixture file in that folder, and the call fails:

```text
File is covered by a Read deny rule in your permission settings and cannot be written.
```

A `Read` deny rule also stops the Edit and Write tools on any path it matches, including when the file doesn't exist yet. Both tools change content Claude must be able to read back, so Claude Code refuses before any file access. An Edit call gets the same message ending `and cannot be edited`. NotebookEdit isn't covered by `Read` deny rules. Before v2.1.228 the rule blocked only Edit. To allow the new file, Noah narrows or removes the rule in `/permissions`.